The managing partner of a wealth management firm cannot work out why her advisors are always busy yet see so few clients. Anthropic's case study on Nevis, an AI platform for wealth management built on Claude, gives an explanation. It cites an estimate that financial advisors spend up to 80% of their time on administrative work. The cause it identifies is client data scattered across multiple siloed, outdated technology systems. Because of that, advisors spend hundreds of hours pulling data from one platform to another, managing entries in the CRM (the firm's client record system), drafting follow-up emails and documenting meeting notes. The case study says this slows advisors down, limits firm growth and restricts access to expert financial advice for millions of families. Nevis was built to automate these tasks end-to-end.